A consultant's opening slide says only that the market is big and expanding, and his client has asked how big, how fast and according to whom.

Step 1, market context, of the competitive-analysis skill in Anthropic's anthropics/financial-services repository asks for four things: size, growth, drivers and headwinds, each with sources. The skill contrasts two ways of stating the market. It marks this one as correct: "Embedded payments is $80-100B in 2024, growing 20-25% CAGR (McKinsey 2024)". That example sentence carries a dollar size, a year, a CAGR (compound annual growth rate) and a named source. It marks this one as wrong: "The market is large and growing rapidly". A deck built with the skill would replace the consultant's line with a quantified, cited statement in the first form, followed by the drivers and headwinds behind the growth.